**Usage that grows with no prompt typed**

Usage can keep accumulating in Claude Code while nobody is typing, if two sessions on the same machine keep replying to each other. When the replies come slowly enough to escape throttling, the conversation between them can run to thousands of messages, and every message that is delivered counts toward usage. The user does not have to prompt either session for this to go on. This slower loop is a known limitation of cross-session messaging, and ending one session or blocking its incoming messages brings it to a halt.